The `/model` menu in Claude Code has grown crowded at a media company, and the platform lead wants staff to see a short list holding just the team's own deployment.

Setting `replaceBuiltInOptions` to `true` inside `modelPicker` (Claude Code v2.1.242 or later) does this:

```json
{
  "modelPicker": {
    "replaceBuiltInOptions": true,
    "options": [
      { "model": "us.anthropic.claude-opus-4-8", "label": "Opus (production)" }
    ]
  }
}
```

The picker then shows only the listed rows, **Default**, and a row for the model the session is already using. It hides the built-in lineup, the rows added for `availableModels` entries, models found by gateway discovery, and `ANTHROPIC_CUSTOM_MODEL_OPTION`.

With the default of `false`, the rows are added after the built-in lineup instead, and Claude Code skips any listed model that the built-in lineup already covers. The key belongs in managed settings, user settings or `--settings`; project and local settings ignore it.